**I keep seeing "container" types in the Claude Messages API. Are those about computer use?**

The tool they relate to is code execution. In the Claude API's beta Messages reference, `BetaContainer` holds information about the container used in the request, and its description ties it to the code execution tool. A neighboring type, `BetaContainerSkill`, represents a skill that was loaded in a container, and it is labeled a response model. So the first type describes the container a request used, and the second describes one skill loaded into such a container.